**I've got a token with a `user_authorization` list. What would the `groups_jsonpath` expression look like for the Claude apps gateway, and is matching on the app's name OK?**

Match on an ID instead. This `gateway.yaml` example takes the role names from the entry whose `resource_id` equals `<id>` and treats them as the user's groups:

```yaml
oidc:
  groups_jsonpath: $.user_authorization[?@.resource_id=='<id>'].permissions[*].name
```

Swap the field names and `<id>` for the ones your identity provider (IdP) uses. The filter is what stops roles belonging to other applications from counting as groups in the Claude apps gateway, so base it on an ID that the IdP assigns rather than on a display name. You set `groups_jsonpath` in place of `groups_claim`, and each gateway replica needs v2.1.331 or later; an older one won't boot with the key.